**Letting Claude retry an action that auto mode stopped**

Suppose Claude attempts a step during a Claude Code session in auto mode, and the classifier model that checks actions in your place rejects it. You may see a notification about the block. If you want the step to go ahead, your approval allows Claude to try it again. The place to give that approval is `/permissions`: open it, go to the **Recently blocked** tab, and approve the entry for the stopped action.